**Q: My dashboard counts every `succeeded` result in a Claude batch as an answered prompt, yet a few of those rows turn out to be declined requests. How can both be true?**

The dashboard is reading the wrong field. In Claude Platform's batch processing, a request that a safety classifier declines is still reported with the result type `succeeded`. The decline shows up one level down, in the message's stop reason, which is `refusal`. So `succeeded` on its own doesn't tell you that the prompt was answered. Split the count in two: succeeded results whose stop reason is `refusal`, and succeeded results with any other stop reason. Batches have no server-side fallback, so the first group is the one you collect and consider sending to another model.